# Postmortem: a release-notes script that stopped halfway

**What the script does.** It is written with the Anthropic TypeScript SDK and reads documents from a Model Context Protocol (MCP) server through a connected client, `mcpClient`. Each document goes to Claude with a short instruction, by way of the SDK's beta MCP helpers:

```typescript
const resource = await mcpClient.readResource({ uri });
await anthropic.beta.messages.create({
  model: "claude-opus-5-6",
  max_tokens: 1024,
  messages: [
    {
      role: "user",
      content: [
        mcpResourceToContent(resource),
        { type: "text", text: "Summarize this document" }
      ]
    }
  ]
});
```

**What happened.** One resource had a MIME type that the Claude API doesn't support. `mcpResourceToContent()` threw `UnsupportedMCPValueError`, nothing caught it, and the run ended.

**Why it surprised us.** Our agent uses the same server through another pairing: `listTools()`, then `mcpTools()`, then `anthropic.beta.messages.toolRunner()`. When a tool there returns an unsupported value, such as a resource link or an unsupported MIME type, the runner sends Claude a tool result with `is_error: true` instead of throwing that error. We assumed the converters were equally quiet.

**Fix.** That resource is now uploaded as a file. `readResource()` has a second partner, `mcpResourceToFile()`, which accepts any MIME type and feeds `anthropic.files.upload()`:

```typescript
const fileResource = await mcpClient.readResource({ uri });
await anthropic.files.upload({ file: mcpResourceToFile(fileResource) });
```

**Follow-up.** The script also fetches a prompt with `getPrompt()` and passes it through `mcpMessages()` to `anthropic.beta.messages.create()`. Since `mcpMessages()` throws the same `UnsupportedMCPValueError` on unsupported values, both conversion calls now sit inside `try`/`catch`.